A university lab technician, Owen, is cleaning up a Windows workstation where a student had installed Claude Code with the PowerShell one-liner `irm https://claude.ai/install.ps1 | iex`. That is a native installation, and removing it means deleting the executable and the version files. In Windows PowerShell:

```powershell
Remove-Item -Path "$env:USERPROFILE\.local\bin\claude.exe" -Force
Remove-Item -Path "$env:USERPROFILE\.local\share\claude" -Recurse -Force
```

One trace remains after those commands: the `PATH` entry that Claude Code's installer added. Owen opens **System Properties > Environment Variables**, edits the user `Path` variable, and deletes any entry that ends in `.local\share\claude\bin`.

These steps apply to the native installation only. A copy of Claude Code installed with WinGet or npm has its own uninstall command, and a second installation like that is a likely cause if `claude` keeps running.